**How to check from a back end whether a customer is linked to a Claude Platform OAuth app (beta)**

In linked billing, a customer is represented by a user profile in your organization. These steps read that profile's link status for one OAuth app, using cURL.

1. Find the customer's user profile ID (`uprof_…`), which you stored when you linked them, and your app's client ID.
2. Get an access token for your app's operator service account from Workload Identity Federation. The federation rule that issues it needs the `workspace:developer` scope. That scope is the default.
3. Put the token in `ANTHROPIC_AUTH_TOKEN`, and set the variable only where you run cURL. The Anthropic SDK and CLI would otherwise use it in place of federation.
4. Call `GET /v1/user_profiles/{id}` with the client ID in the `oauth_app_id` query parameter and the `user-profiles-search-2026-08-30` beta header:

```bash
curl "https://api.anthropic.com/v1/user_profiles/uprof_01HV9Z?oauth_app_id=clid_01ABcDeFgHiJkLmNoPqRsTuV" \
  -H "authorization: Bearer $ANTHROPIC_AUTH_TOKEN" \
  -H "anthropic-version: 2026-10-21" \
  -H "anthropic-beta: user-profiles-search-2026-08-30"
```

5. Read `connection_status.type` in the response. The value `connected` means that a connection to your app is active. The value `disconnected` means that the profile was once linked and its connections have since ended. The value `not_connected` means that the profile was never linked to your app.

The request goes over plain HTTP for a specific reason: the SDK doesn't send `oauth_app_id`, which is the parameter that names your app in this check.